Finals are a month away and Farah has a Property syllabus, a thick casebook, messy class notes and no course summary. She hopes to feed in the syllabus and receive a completed document. The outline skill in the Law Student Plugin from Anthropic's claude-for-legal repository will not do that: it won't generate a populated outline from a syllabus alone.

```
/law-student:outline-builder [subject]
```

What it does is build or extend an outline in Farah's own format from class materials. It sets up a scaffold, meaning a topic tree, sub-topic slots and case placeholders. Then it asks Socratic questions while she fills in the rules from her own notes and casebook. The plugin's README describes this as a softer form of the rule that the plugin does not write the work for the student.